A plugin that already passed validation in the developer portal is checked against the rules of Anthropic's directory once more after submission, and it also goes through a security scan. Both happen on each scan. The directory scans whichever commit is newest on the branch or tag it follows for the plugin, called the tracked branch or tag. What sets this off is the developer selecting **Submit for review**.